Developers who want to build support and engagement workflows on Zoom Contact Center, whether on an app, web, or mobile surface, have a dedicated use case in the Zoom plugin for Claude. That plugin helps plan, build, and debug Zoom integrations and is published as partner-built content in the anthropics/knowledge-work-plugins repository on GitHub. The use case is titled Contact Center Integration.